A verification loop in Claude Code, the process in which Claude checks and attempts to fix its work, is not limited to qualitative checks. Delba de Oliveira's July 22, 2026 article says that anything a developer keeps having to enforce by hand qualifies for capture. Its example is "Reject any migration that drops a column without a backfill step", a deterministic rule that no generic linter will catch but a project-specific one will.